Samuel maintains an HR dashboard for a Claude Enterprise organization and wants to match each Claude Academy course record to the employee it belongs to.

The beta List Academy Enrollments endpoint of the Claude API (`GET /v1/organizations/academy/enrollments`) names the member in each enrollment's `actor` object. For a user, it looks like this:

```json
"actor": {
  "email_address": "user@example.com",
  "type": "user_actor",
  "user_id": "user_01WxYzAbCdEfGhJkMnPqRsTu"
}
```

Samuel can join on `email_address` or `user_id`, but his code should first confirm that `type` is `"user_actor"`. Other actor types can be added, so `type` has to be checked before the other fields are read.

He calls the endpoint with an Admin API key that has the `read:academy` scope. It is limited to Claude Enterprise organizations, so Claude Platform (Claude Console) organizations and organizations with HIPAA readiness enabled cannot use it.